"Claimed" and "named, not run" are two labels for business rules that do not count as tested. The first applies when only the notes mention the rule, the second when only a skipped, pending or failing test does. To count, a rule id like `RULE-017` (or `rule017`) must appear in the name of a passing test or its class, or on a test file's line that is not marked skipped or pending, provided that file's class passed. This standard is applied by `modernize-verify` in Claude Code's code-modernization plugin.